The informed consent subsection (10.1) of Anthropic's clinical-trial-protocol skill, in the anthropics/healthcare repository, names three kinds of consent document. Adults receive an informed consent form (ICF). Minors under 18 years give assent. Optional consents cover future use of specimens or data and genetic research. For compliance, the skill cites 21 CFR Part 50, ICH-GCP E6(R2), the requirements of the institutional review board (IRB), and HIPAA Authorization, the last of these for US studies.